**The Slides and Design templates for Claude artifacts**

Slides and Design are two of the templates that users can pick when creating an artifact in Claude, and admins on Team and Enterprise plans enable them under Templates in Organization settings > Artifacts. Slides starts a deck that the user can present, restyle with a design system, and export to PowerPoint. Design lays out screens, flows, and graphics as artboards that the user can edit by hand.